**Q: I'm new to administering Claude Desktop on 3P. Where can our developers add their own MCP servers for Code sessions, and will those servers always load?**

Users can define MCP servers on Claude Code's side in three ways: in `~/.claude.json`, in a project's `.mcp.json`, or by running `claude mcp add`.

A server defined that way isn't guaranteed to load. Claude Desktop translates configuration keys such as `managedMcpServers`, `isLocalDevMcpEnabled`, `allowedPluginMcpServers` and `deniedPluginMcpServers` into Claude Code managed settings and supplies them to each Code session as policy. That policy decides which servers load, and it takes precedence over user and project settings. If you have deployed a separate Claude Code policy, it can replace the one that Claude Desktop supplies.